One backend at a pet-food subscription company calls Claude through Amazon Bedrock, and another goes through Amazon Bedrock (bedrock-runtime). Both write feeding tips with Messages API requests. The developer assumes that the two need different monitoring plans and has started separate latency logs.

OpenTelemetry tracing can cover both. It is a vendor-neutral standard that records each request as a trace composed of spans, or individual steps, which show up in the observability platform a team already uses.

Amazon Bedrock and Amazon Bedrock (bedrock-runtime) are named as separate platforms, yet their OpenTelemetry support is identical. Messages API tracing is available on all models on each, and Managed Agents is listed on neither. Moving from one to the other would not add Managed Agents tracing; among AWS options, that is listed for Claude Platform on AWS.